Funds, specific companies and LPs (limited partners) are the three kinds of subject across which a user can both look at and work with investment data in Claude, once that data is connected. The connection comes from Hanover Park, a plugin in the Claude marketplace that brings a user's Hanover Park data within Claude's reach.